# Troubleshooting: List Sessions returns the wrong sessions

These entries cover `GET /v1/sessions`, the List Sessions endpoint of the Claude API's Managed Agents beta.

## An archived session has disappeared from the list

Archived sessions are left out unless you ask for them. The boolean query parameter `include_archived` defaults to false. Send `include_archived=true` to see them alongside the others.

## `agent_version` has no effect

A request such as `/v1/sessions?agent_version=1` does not filter by version, because `agent_version` only applies when `agent_id` is set too. `agent_id` selects sessions created with that agent, and the int32 `agent_version` then narrows by version:

```bash
curl -G https://api.anthropic.com/v1/sessions \
    -d agent_id=agent_011CZkYpogX7uDKUyvBTophP \
    -d agent_version=1 \
    -H 'anthropic-version: 2026-10-21' \
    -H 'anthropic-beta: managed-agents-2026-04-01' \
    -H "Authorization: Bearer $ANTHROPIC_API_KEY"
```

## One call does not return all the sessions

`limit` sets the maximum number of results for a request, and its ceiling is 100. A list of several hundred sessions cannot be fetched in one call. Check `next_page` in the response. If it holds a string, send that string as the `page` query parameter to get the following page, and continue until it is null.

## There seems to be no way to go back a page

The endpoint has one pagination parameter, `page`, and it serves both directions. A previous response's `next_page` moves forward, and its `prev_page` moves backward. Both are opaque cursors, strings meant to be passed back unchanged, so `page` takes one of them and not a page number. On the first page `prev_page` is null because nothing precedes it.